`--max-items N` caps the total number of results that a list command returns in Anthropic's `ant` CLI for the Claude API. List endpoints paginate automatically, and this flag bounds the result set so that no pipe through `head` is needed. It differs from `--limit`, which only sets the server page size. Setting it to 1 captures the ID of the first Claude Managed Agents agent (beta) in a variable:

```sh
FIRST=$(ant beta:agents list --transform id -r --max-items 1)
```